Rosa leads product at a small software company. Her team already keeps customer comments, planned features and written specifications in one system, and she wants her AI assistant to work from that material instead of from pasted excerpts.

Her team's system is Productboard, a product management platform where teams capture customer feedback, plan features and initiatives, and write specs. The Claude marketplace lists a Productboard connector, and its purpose is to let Claude work directly with that data. The feedback, features, initiatives and specs that Rosa's team maintains are the material the connector is meant to reach.

The listing has an "Add to Claude" button for adding the connector. One condition comes first: a Productboard workspace admin needs to turn on MCP access. Once connected, Claude sees only what Rosa herself can see in Productboard.